**I've built integrations for years, and an emailed CSV always felt like the fallback you settle for. Doesn't Anthropic's small-business plugin treat it the same way?**

It doesn't. The build-connector skill's discovery guide states flatly, "This is not a lesser option." A scheduled export has no tokens to expire, no rate limits, no vendor API changes to track, and no per-task bill, so for a once-daily need the guide considers it often strictly better than a live integration. The guide does admit two weaknesses: latency, and a quiet failure mode. For those, it sends Claude to section 3 of the skill's `paths.md`, which covers the setup and a staleness check.